Suppose someone changes a skill's `display_name` in a configuration for the Anthropic Terraform provider. That edit replaces the `anthropic_skill`, which would delete all of its versions, but on a protected skill the plan fails instead. Running `terraform destroy` against a protected resource, or removing its block from the configuration, likewise ends in a failed plan that destroys nothing. The argument behind this refusal to destroy or replace is `deletion_protection`.